The founder of a small travel agency is about to move a browsing assistant from a demo to real customers. She asks her developer what could actually go wrong if a website slipped the assistant some instructions of its own.

That attack is called prompt injection: adversarial instructions placed in content the agent encounters, meant to hijack its behavior. Anthropic's article "Best practices for computer and browser use with Claude", published in May 2026, warns that prompt injection becomes a correspondingly more serious risk as computer use agents become more capable and more widely deployed.

The reason is that the agent acts. An agent that can click, type and navigate can be manipulated into real-world actions such as filling out forms, downloading files or navigating to malicious URLs. Anthropic calls building robust defenses against these attacks essential for any production deployment, which applies to the agency's launch.